The Ticket Tailor plugin for Claude manages event occurrences with five listed tools. Three of them are named for changes and two for retrieval:

```
event_occurrence_create
event_occurrence_update
event_occurrence_delete
event_occurrence_by_id_get
event_occurrences_get
```

Only the last name uses the plural "occurrences." These tools are listed separately from the plugin's event series tools, whose names begin with `event_series_`.